**Need a friendlier voice from Claude Opus 4.8 for a customer help assistant. One or two lines I can paste?**

Add this to your prompt:

```text
Use a warm, collaborative tone. Acknowledge the user's framing before answering.
```

The instruction is useful because the natural tendency of Claude Opus 4.8 in long-form writing is direct and opinionated, with little validation-forward phrasing (wording that opens by affirming the user) and few emoji. The first sentence sets the overall warmth. The second asks the model to recognize how the customer put the question before it replies. If your help assistant already has a style prompt, re-check it against this baseline of Claude Opus 4.8 as well.